`DELTA_CATALOG.md` is required by the `modernize-brief` command of the code-modernization plugin when the target is a newer version of the same stack, a move called an uplift. An uplift's phase order is decided by its version deltas, above all by whether the existing tests can run on the target runtime. If the catalog is missing, Claude is told to produce it first, with the version-delta-analyst agent or by running the uplift command through its delta-catalog step, and to wait for the result. The brief is never written before the catalog exists, and deltas are never guessed.

```
/code-modernization:modernize-uplift $system <source> $target_stack
```